# Design Note: Two Ways to Give Claude Access to the Web

**Context.** Our product has two web workloads. One looks up information on a known set of sites. The other fills in forms on a web portal and downloads the resulting reports.

**Lookup workload: Claude Managed Agents web tools.** A Managed Agents agent has `web_search` and `web_fetch` tools, and since August 19, 2026 their reach can be restricted by site. We set `allowed_domains` on each tool's entry in the `agent_toolset_20260401` `configs` array. The alternative, `blocked_domains`, names sites to exclude, which suits us less because our site list is fixed. Two tool-specific options are available if needed, `user_location` on the search entry and `max_content_tokens` on the fetch entry.

Compatibility risk on the wire is low. Entries are still identified by `name`, the `type` field is optional, and requests limited to `name`, `enabled`, and `permission_policy` continue to work. Our code that uses a typed SDK needs review, because `configs` entries there become per-tool types.

**Portal workload: browser use.** The browser use tool, `browser_toolset_20260801`, launched on August 19, 2026. As a client toolset, it drives a browser that our application hosts, so we must run that browser. It operates in the viewport instead of a full desktop and reads the accessibility tree, elements, forms, and tabs. Form input and download reporting match the portal task directly, and element references and tab management come alongside screenshot-and-click control. File upload is opt-in, and we leave it off because the portal task needs none.

**Model and platform.** We chose Claude Sonnet 5 for browser use. The toolset, like `computer_toolset_20260801`, also became available for Claude Fable 5, Claude Mythos 5, Claude Opus 5, and Claude Opus 4.8. Google Cloud support arrived on August 20, 2026 with identical `tools` entries.